"Can I just give Claude something short that explains its own API?" The question comes from a contractor who is adding a feature to a dental-lab order system and has Claude helping with the integration code. So far he has been summarizing the Claude API from memory in a few paragraphs at the top of the chat, and he doubts that his summary is right.

Anthropic wrote a document for exactly this use. Its title is "API primer for Claude ingestion", and it is a concise API guide whose intended reader is Claude. It lives here:

```
https://platform.claude.com/docs/en/claude_api_primer
```

The contractor can open that address and supply the primer to Claude in place of his own paragraphs. It fits because it is brief and because it was meant from the start for Claude to take in.